Deal execution, investment analysis, risk management, and operational efficiency are the four areas in which Anthropic says one of its webinars gives practical insights on reaching measurable outcomes. The intended audience covers those still evaluating AI for a team as well as those expanding existing deployments. That on-demand session is called "Advancing Claude for Financial Services."